**Zoom Contact Center SDK: native/mobile lifecycle order**

The Zoom Contact Center SDK for native mobile apps has a common lifecycle order, which the Zoom plugin's Contact Center runbook (in Anthropic's knowledge-work-plugins repository) lays out in six steps:

1. Initialize the SDK context early.
2. Get the service instance.
3. Initialize the service with `ZoomCCItem`.
4. Register the listener or delegate.
5. Call `login()` where it is required, typically for chat and ZVA.
6. Call `fetchUI()` to present the channel view.